**For an admin, does Get User return `type: "admin"`?**

*I'm writing a test fixture for the Claude API call that fetches an organization member. I guessed `type` holds the role, and `added_at` is a Unix number. Right?*

Neither guess matches the example response for Get User (`GET /v1/organizations/users/{user_id}`). There, `type` is `"user"`, and `"admin"` appears in a separate `role` field. `added_at` is a timestamp string, `"2024-10-30T23:58:27.427722Z"`, rather than a number. The example `id` begins with `user_`. The relevant part for your fixture is:

```json
{
  "id": "user_01WxYzAbCdEfGhJkMnPqRsTu",
  "added_at": "2024-10-30T23:58:27.427722Z",
  "role": "admin",
  "type": "user"
}
```

The full example also carries `email` and `name`. `"admin"` is simply the role of the member in that example.